**Worked example: detecting screen sharing in the Zoom Windows Meeting SDK**

The Zoom plugin in the GitHub repository anthropics/knowledge-work-plugins, a Claude plugin for planning, building and debugging Zoom integrations, includes an SDK architecture guide for the Zoom Windows Meeting SDK. One of its examples logs when screen sharing begins and ends, in three steps.

The work starts in the header `meeting_sharing_interface.h`. Its event interface, the class whose callbacks a program fills in, declares this pure virtual method:

```cpp
class IMeetingShareCtrlEvent {
    virtual void onSharingStatus(SharingStatus status, unsigned int userId) = 0;
};
```

Next comes a listener that inherits the interface and overrides the callback. It compares the status with two values: `Sharing_Self_Send_Begin` produces a "started sharing" line and `Sharing_Self_Send_End` produces a "stopped sharing" line.

```cpp
class ShareEventListener : public IMeetingShareCtrlEvent {
    void onSharingStatus(SharingStatus status, unsigned int userId) override {
        if (status == Sharing_Self_Send_Begin) {
            std::cout << "[SHARE] User " << userId << " started sharing" << std::endl;
        } else if (status == Sharing_Self_Send_End) {
            std::cout << "[SHARE] User " << userId << " stopped sharing" << std::endl;
        }
    }
};
```

Registration takes two lines. The first obtains the share controller from the meeting service object, and the second hands it a new listener:

```cpp
IMeetingShareController* shareCtrl = meetingService->GetMeetingShareController();
shareCtrl->SetEvent(new ShareEventListener());
```

No line of this program calls `onSharingStatus`. Listeners in this SDK follow the observer pattern: once `SetEvent` has run, the SDK holds the listener internally and invokes its methods itself when an event occurs. According to the guide, the SDK also manages the listener's lifecycle, which is why the object is created with `new` and its cleanup is left to the SDK.